A platform engineer named Tomasz has been asked to approve an automated reviewer that checks URLs on pull requests. Before agreeing, he wants to know which shell commands the reviewer is permitted to run.

For the link-review command in the anthropics/claude-cookbooks repository, the answer is in the frontmatter at the top of `.claude/commands/link-review.md`. The `allowed-tools` field lists exactly three GitHub CLI (`gh`) commands:

```
allowed-tools: Bash(gh pr comment:*),Bash(gh pr diff:*),Bash(gh pr view:*)
```

These are `gh pr view`, `gh pr diff` and `gh pr comment`, and nothing else appears in the list. The set suits the job: the command reviews links in a pull request's changed files and posts its findings as a comment on that pull request. Tomasz can check all three entries by reading that single line.